**A "locked period" error during fiat alignment in TRES**

An error about a "locked period" signals that the transaction falls in an accounting period that has been closed. Claude is instructed to tell the user and make no attempt to force the change. The error can come back from the call that aligns a sub-transaction's fiat value with an ERP invoice or bill, which receives the sub-transaction ID as `id`, the item's `origAmount` as a string in `newFiatValue`, and `currency: "usd"`. That call, as the TRES Finance plugin's `tres-invoice-bill-matching` skill for Claude Code describes it, is `setManualFiatValue`:

```graphql
setManualFiatValue(id: $id, newFiatValue: $newFiatValue, currency: $currency) { success }
```